**Briefing: the Compliance API becomes self-serve**

*What changed.* Anthropic published a changelog entry titled "Compliance API is now self-serve", filed under the API account type. It announced that certain admins can now switch on the Compliance API on their own in Claude Console. The entry states that no request to the Anthropic account team is needed, and that it is generally available.

*Who it covers.* The option is open to admins of two kinds of organization, provided that the organization is eligible: standalone Claude API organizations and Claude Platform on AWS organizations.

*What happens on activation.* There is no waiting period. Anthropic says that turning on the Compliance API "takes effect right away and also turns on audit logging." An admin who enables the Compliance API should expect audit logging to be on as a result of the same action.

*What self-serve activation does not include.* Reading chats, files, and projects through the Compliance API needs a Claude Enterprise organization. This condition is separate from the ability to turn the Compliance API on. An admin of an eligible standalone Claude API organization can enable it in Claude Console, see it take effect immediately and have audit logging running, while access to chats, files, and projects still depends on having a Claude Enterprise organization.